A container build, or an install command that sends its output to a file with `> install.log`, gives the installer no terminal, and Claude Code's folder is then not added to PATH. The same outcome follows when `CI` is set to `1` or `true`, when the install runs inside WSL, or when some other `claude` remains on PATH once installation ends. These are setups where the Claude Code installer leaves PATH unchanged, so putting the install directory (`~/.local/bin` on macOS/Linux, `%USERPROFILE%\.local\bin` on Windows) on PATH is your job.